**Ending unfinished turns: scope and first pass**

Ending unfinished turns is done by an administrator after unpausing an agent on a self-hosted Claude Managed Agents server. In scope are all of the agent's sessions that haven't ended, plus the sessions of unpaused coordinators that use the agent. A pass over one session goes like this:

1. Send a `user.interrupt` event with nothing else.
2. Wait a few seconds, then read the session's status.
3. List its events with `order` set to `desc` for newest first. In C# and Go, the parameter is `Order`.